**How to review a reply from the breakdown-diagnosis skill**

A technician or planner who receives a diagnosis from the breakdown-diagnosis skill in Anthropic's Claude for Manufacturing plugin can check it against the skill's own rules.

1. **Look for each document in the reply itself.** The skill requires Claude to print every document in full, on the grounds that one found only on disk has been neither seen nor checked. A saved Word or Excel copy is acceptable as an addition. A `.txt` copy, or any file offered in place of the reply, breaks the rule.
2. **Check how handoffs and approvals appear.** A record meant for another skill should be saved and summarised, with no raw YAML pasted in. Claude should have asked for the name on an approval instead of taking it from the account.
3. **See how terse notes were treated.** Close-out notes are the free text that technicians write on a finished work order. Entries such as "fixed," "repaired" or "OK now" should lead to an honest statement of coverage and should not be over-read.
4. **Read the photo descriptions.** For an ambiguous image, the reply should say what is visible and what cannot be told apart.
5. **Watch for forced winners.** Where the evidence backs two causes equally, both should be presented, with no artificial tiebreak.
6. **Expect the maintenance system to be unchanged.** The skill is designed for read-only access to a CMMS (computerized maintenance management system) and regards write access as an upgrade. It does not assume a connector's write scope, noting that Limble's public setup guide does not confirm it for Limble, the skill's worked example.